To experiment with a new product, revise it, and learn what users think of it, Anthropic releases new products in open beta. The company behind Claude cites this practice when describing how it handles user safety, since it expects new ways of interacting with Claude to bring new types of potential harm. The open beta launch is what gives it room to iterate and listen to user feedback.